**Picking an authoring pattern by the problem at hand**

Three different needs point to three different techniques when writing an Agent Skill for Claude Platform. Does the result need a particular shape, such as a report layout? Provide the output format, which is the template pattern. Does quality hinge on Claude seeing the style and level of detail? Include pairs of input and output, which is the examples pattern. Must Claude choose among procedures depending on the task? Guide it through each decision point, which is the conditional workflow pattern.